**Q: Total beginner here. Is Claude basically a giant searchable archive that pastes together bits of whatever it read?**

No. Large language models such as Claude are trained on varied content, including text, images and multimedia, so that they learn the patterns and connections between words and content. Anthropic describes this training as important for the model to perform effectively and safely.

According to Anthropic, the models don't store text the way a database does, and they don't simply "mash-up" or "collage" existing material. They pick up general patterns in text in order to help people create new content. Once training is finished, the models have no access to the original training data and do not pull from it.